A mobile developer is adding a "my day" screen to an employee app. It should show the person's desk bookings in Zoom and let them tap to arrive or leave. Her manager also wants a list of the desks that were freed because time ran out.

Three operations under the Workspaces tag of the Zoom Rooms API cover this, according to the Zoom plugin's `rooms.md` in anthropics/knowledge-work-plugins:

```
GET  /workspaces/users/{userId}/reservations
POST /workspaces/events
GET  /workspaces/released_workspaces_by_timeout
```

The first, `userListReservations`, gets a user's workspace reservations and is addressed by `{userId}`. The second, `reservationEvent`, handles both checking in and checking out of a reservation. The third lists workspaces released by timeout, and its operation ID is spelled `getWorksapceReservationReleaseInof` in the inventory. She should confirm the exact scopes for each on its Zoom API Hub operation page before implementing.